**Q: I need the underlying HTTP library's response object, not the SDK's wrapper. Where is it after a `.with_raw_response` call?**

Look at the `.http_response` attribute. On the synchronous `Anthropic` client of the Anthropic Python SDK, a method called through `.with_raw_response` returns an `APIResponse`, and its `.http_response` holds the `httpx2.Response`.

```python
response = client.messages.with_raw_response.create(
    max_tokens=1024,
    messages=[{"role": "user", "content": "Hello, Claude"}],
    model="claude-opus-5-6",
)
raw = response.http_response  # httpx2.Response
```

The async client, `AsyncAnthropic`, hands back a different type, `AsyncAPIResponse`. With that object you must await four methods: `.parse()`, `.read()`, `.text()`, and `.json()`. For example, getting the message becomes `message = await response.parse()`.